**Q: Our router picks among Claude Fable, Mythos, Opus and Sonnet models. What should I budget for populating the 5-minute versus the 1-hour prompt cache on each?**

Populating the cache is billed as a cache write, with one rate per duration. Prices are USD per million tokens:

| Claude models | 5-minute | 1-hour |
| :-- | :-- | :-- |
| Sonnet 5.6, 5.5, 5 | $2.50 | $4 |
| Sonnet 4.6, 4.5, 4 | $3.75 | $6 |
| Opus 5.6, 5.5 | $5 | $8 |
| Opus 5, 4.8, 4.7, 4.6, 4.5 | $6.25 | $10 |
| Fable 5.2, Mythos 5.2 | $10 | $16 |
| Fable 5.1, Mythos 5.1, Fable 5, Mythos 5 | $12.50 | $20 |
| Opus 4.1, Opus 4 | $18.75 | $30 |

Mythos models are limited availability, and Opus 4.1, Opus 4, Sonnet 4.5 and Sonnet 4 are retired except on some cloud platforms.